Going back to inspecting everyone with Inference hooks, the Claude Enterprise feature that gets allow or deny verdicts from your AI security server, takes one switch: turn off **Limit by role** and confirm. That deletes every role exclusion and ends the **Only selected roles** mode. Moving from exclusions to a selected-role trial works differently. An organization can't combine the two, so the exclusion list must be emptied first, and only then should **Inspect** be changed to **Only selected roles**.